Schema validation in the Model Context Protocol (MCP) 2026-07-28 is tied to the schema's dialect, meaning the JSON Schema version named in `$schema` or, when that field is absent, the default 2020-12. A schema MUST be valid under that dialect, and clients and servers MUST validate it accordingly. If the declared dialect is one the implementation does not support, it MUST handle the case gracefully by returning an appropriate error that says so. This schema declares draft-07 and is validated as draft-07:

```json
{
  "$schema": "http://json-schema.org/draft-07/schema#",
  "type": "object",
  "properties": {
    "name": { "type": "string" }
  },
  "required": ["name"]
}
```